# Qt and GTK compared: handing a Zoom frame to the interface

Two example renderers in the Zoom plugin's Video SDK Linux guide, found in Anthropic's knowledge-work-plugins repository, convert each incoming YUV420 frame to RGB inside `onRawDataFrameReceived` and draw it later in a separate handler. They move the picture between those two places in different ways.

| Step | Qt (`QtVideoWidget`) | GTK (`GtkVideoRenderer`) |
|---|---|---|
| Wiring | `frameReceived` signal connected to the `updateFrame` slot | Drawing area's `"draw"` signal connected with `g_signal_connect` |
| What is handed over | A copy of the image, `img.copy()` | A shared RGB buffer |
| Safeguard | Signal emission, marked thread-safe in the guide | A `std::mutex` locked in both frame callback and draw handler |
| Redraw request | `update()` | `gtk_widget_queue_draw` via `g_idle_add` |
| Drawing function | `paintEvent` | `on_draw` |

Qt's version sends the frame with `emit frameReceived(img.copy());`. The receiving slot looks like this:

```cpp
void updateFrame(QImage img) {
    pixmap_ = QPixmap::fromImage(img);
    update();  // Trigger repaint
}
```

After that, `paintEvent` draws the stored pixmap with `painter.drawPixmap(rect(), pixmap_)`.

GTK's version keeps the RGB buffer as a member that the frame callback fills and the draw handler reads, and the mutex guards it in both places. The signal is connected through a static function that passes control to the member `on_draw`:

```cpp
g_signal_connect(drawing_area_, "draw", G_CALLBACK(on_draw_static), this);
```

To trigger the redraw on the main thread after each conversion, it registers a callback with `g_idle_add`. That callback queues the draw with `gtk_widget_queue_draw` and returns `G_SOURCE_REMOVE`.